A car-sharing cooperative's developer asked the new Claude support chatbot six questions, liked the answers, and marked the prompt as done. The operations manager wants to know what "done" was measured against.

Prompting often requires testing and optimization before it is production ready, and Anthropic's customer support agent guide describes how to judge readiness: evaluate the chatbot's performance through a systematic process that combines quantitative and qualitative methods. The cooperative might count how many test questions get correct answers and also have staff read conversations for tone. The evaluation is built on success criteria that the team has defined. A strong empirical evaluation based on those criteria, meaning one that rests on observed results, is what allows the team to optimize the prompts.